**I've got gcloud set up on my laptop and want to submit a Claude batch through Google Cloud. What do I put in the auth header?**

For Google Cloud (Anthropic managed), the curl example that creates a Message Batch uses a Google application-default access token as the bearer token. The token is printed by `gcloud` and substituted inline, next to the API version header:

```bash
-H 'anthropic-version: 2026-10-21' \
-H "Authorization: Bearer $(gcloud auth application-default print-access-token)"
```

Keep the double quotes on the second header so that your shell runs the command inside `$(...)`. The header name matches the Claude API example, but that one carries `$ANTHROPIC_API_KEY` while this one carries the Google token. The request goes to the `claude.googleapis.com` URL that includes your project and workspace ID.